Apollo GraphOS Tools, the hosted MCP server listed in the Claude marketplace as "GraphOS MCP Tools", provides three tools to AI coding agents. They are ApolloDocsSearch, described as Docs Search; ApolloDocsRead, described as Docs Read; and ApolloConnectorsSpec, described as Connectors Spec. The first two work on Apollo's documentation, and the third covers the Apollo Connectors specification.